A technical writer drafts refusal messages for a developer tool, using line breaks and angle-bracket placeholders. In testing, the messages come out flattened and missing characters.

Her messages are deny reasons returned as `{ allow: false, reason: '...' }` by an ask callback, the function that decides unlisted hosts in the Anthropic Sandbox Runtime. The runtime sanitizes a reason before storing it. Each run of control characters (line breaks and tabs included) or invisible ones (zero-width characters and bidi controls) becomes one space. `<` and `>` are removed, so `re-run with <host> listed` is stored as `re-run with host listed`. The ends are trimmed.

The result is cut to 500 characters, counted as UTF-16 code units the way `String.prototype.length` counts them. A reason with nothing left falls back to `user denied`. She should write each reason as one line of plain text.